A developer building a recipe-planning app keeps the whole backend on Google Cloud and wants Claude to suggest weekly menus through a service that Google itself runs. Claude Models on Google Cloud (Google managed) matches that wish, because Google operates it as part of Google Cloud's Agent Platform.

The full name matters when reading setup instructions. Claude has two Google Cloud offerings, and the Google managed one is just one of the pair, so the developer should confirm which offering the project uses before following a guide.

There are two ways to call Claude here. The menu service can use the Anthropic SDK, for example the `AnthropicVertex` client in Python, or the developer can send HTTP requests with cURL.